Cold synthesis means generating eval inputs for a Claude application with no real examples to anchor on. The `/claude-api build-eval` workflow avoids it for two reasons. Evals produced this way come out simplistic, and steering them afterwards costs the user more effort than writing the cases would have. The workflow instead gathers three to five real examples from the user, plus a sentence on what makes a case hard, and synthesizes variations of those.